# Annotated log line: what the Claude API reports for an oversized screenshot

A desktop automation service sends 1920×1080 screenshots, embedded as base64, to a Claude model on the standard resolution tier. Each image block in its Messages requests carries `"transformations": {"oversized_image": "error"}`. That optional field overrides the default, `"downsize"`, under which Claude would shrink the screenshot automatically; `"error"` tells the API to refuse the request. The service logs a 400 `invalid_request_error`:

```text
messages.0.content.0: image dimensions 1920x1080 exceed the maximum image size of a model named on this request and would be downsized to 1456x819; scale the image to at most 1456x819 or set the image's oversized_image setting to "downsize"
```

| Fragment | Meaning |
|---|---|
| `messages.0.content.0` | Position of the failing image in the request. |
| `image dimensions 1920x1080` | The size that was sent. |
| `a model named on this request` | The check uses the limits of every model that the request names. |
| `1456x819` | The largest size at this aspect ratio that all of those models accept. |
| `scale the image ... or set ... "downsize"` | The two available remedies. |

For the automation service, the first remedy is the useful one: scale the screenshot to 1456×819, resend it, and read the returned pixel coordinates against the scaled copy. Switching that image to `"downsize"` also clears the error, but it restores automatic resizing, so Claude's coordinates then refer to the resized image and not to the one the service holds.

The rejection depends on the tier. A 1920×1080 image fits within the high-resolution tier, so the same block passes when every model named on the request is in that tier.